# Worked Example: Testing the Cloudflare Worker Sandbox Demo

Suppose the Cloudflare Worker variant of the self-hosted sandbox demos in anthropics/claude-quickstarts is deployed, its webhook is registered, and its environment key (minted in the Console under Environments, the environment, then Keys) is set. The remaining job is to start a session and watch it run.

Creating a session takes two IDs, the agent's and the environment's. Both are stored in `claude-lock.json`, keyed by the file that declares each resource. From the `cloudflare-worker` directory:

```sh
lock=../webhook-demo/claude-lock.json
agent=$(jq -r '.resources["./agents/webhook-demo.md"].id' "$lock")
environment=$(jq -r '.resources["./environments/webhook-demo.yaml"].id' "$lock")
```

Next, create the session with a first user message and open the Worker's logs:

```sh
ant beta:sessions create --agent "$agent" --environment-id "$environment" \
  --initial-event '{type: user.message, content: [{type: text, text: "Write hello.txt, read it back, then grep it."}]}'
npx wrangler tail
```

The log should show a line beginning `[webhook] polled work=...`, followed by `[runner] dispatched tool=write ...`. The first comes from the webhook side that polls the queue, and the second from the per-session runner.

Once the turn ends, the runner does not stop at once. Under the SDK's default idle policy, which the demo uses, it exits 60 seconds after `session.status_idle` with `stop_reason: end_turn`. If any other event comes in, the clock resets.

The file `hello.txt` is not saved anywhere durable. The demo's filesystem exists in the memory of the session's Durable Object and is lost when that object is evicted. For that reason the README presents this variant as a reference for the runner API and advises against keeping work in it.